Server-side compaction and context editing trim a Claude Fable 5.2 conversation without the client rewriting earlier turns. That matters because the model's prefix check returns a 400 error when thinking blocks are sent back after `system`, `tools` or earlier messages were edited. For new instructions or tool changes, use mid-conversation system messages on platforms that have them. No changes are needed when Claude Code, claude.ai, Claude Managed Agents or the Claude Agent SDK manages the conversation history.